**Lowering the cost of market research briefs**

A consultancy's internal tool uses the Claude API to compile competitor briefs, and the monthly bill has outgrown the budget. The team assumes that asking the model to think less would ruin the briefs.

The control to test is effort (`output_config.effort`), which scales thinking and tool-call depth without changing the model. It is available on Claude models that expose an effort parameter. For research and knowledge work, Anthropic's published runs showed nearly flat curves. The `low` setting gave up a few points for a third to a half off cost per task. `medium` matched the accuracy of `high` for noticeably less, and `high` bought nothing measurable over `medium`. Lower effort is also faster.

Those results are directional, and per-model figures change with each release. The team should run sample briefs at each level its model accepts, changing only `output_config.effort`, and compare quality against cost per completed brief.